**Restricted pool: defined by membership, assigned in claude.ai**

A restricted pool, in Claude Tag, is a self-hosted runner pool that only some members may use. An organization owner moves a Slack channel or workspace onto or off one in claude.ai. The Claude Tag API (beta, Claude Enterprise organizations only) doesn't make that move: a request to put a channel or workspace on a restricted pool returns `400` with `runner_pool_restricted`. If that request also set the channel up, the `error_code` is `slack_channel_set_up_settings_refused` instead.